An issuer has to be registered, and a service account and federation rule created, on Anthropic's side before Kubernetes pods can use Workload Identity Federation (WIF) with the Claude API. One route is to send the issuer and rule values to the Admin API. The guided route uses those same values and builds the resources for you in the Claude Console. It starts at `platform.claude.com/keys/workload-identity`, the Workload identity page, where **Connect workload** followed by the **Kubernetes** tile opens the wizard.